A merge script at a water utility combines claude.ai project lists from three places and ends up with blank IDs in many rows, because it always reads the same field name. The developer needs clean IDs for the project tag endpoints (beta, header `ce-project-tags-2026-10-09`).

Each list stores the ID differently. In the Export CSV from claude.ai's spend by project or tag page, it is the **Project ID** column, when the data is grouped by project. The Claude Enterprise Analytics API returns `project_id`, and List projects in the Compliance API returns `id`. A small Python lookup handles this:

```python
ID_FIELD = {
    "spend_csv": "Project ID",   # grouped by project
    "analytics": "project_id",
    "compliance": "id",
}
```

The Compliance API's `read:compliance_user_data` scope reads every chat, file, and project, so it stays off the key that sets tags.